A developer at a logistics firm, Tomasz, has to let shift supervisors accept or decline swap requests from a card in Zoom chat. His card will have two buttons, and he needs to know how his backend can tell which one was pressed.

The Zoom plugin in Anthropic's knowledge-work-plugins GitHub repository covers this in its team-chat skill, where the button-actions example sets out a three-step pattern for the Zoom Chatbot API:

1. The app sends a card with `actions.items[]`, and each button in it has a unique `value`.
2. When a button is clicked, Zoom sends `interactive_message_actions` to the app's webhook.
3. The app's handler routes based on that `value`.

Because no two buttons share a `value`, the handler can tell them apart. Tomasz could set one button's `value` to `approve_request` and the other's to `reject_request`, then branch on whichever one comes back.